**How does the Sentry autofix quickstart get its own Sentry login for sessions that run with nobody around? I'm fuzzy on what the login script actually does.**

That job belongs to `src/sentry-login.ts`, the OAuth login helper in the Sentry autofix quickstart for Claude Managed Agents. It runs the MCP OAuth flow, made up of discovery, dynamic registration and PKCE, and stores the result in an `mcp_oauth` vault credential. It then runs a validation probe on that credential.

```bash
npm run sentry-login
```

The command prints a URL for authorizing Sentry, writes the access and refresh tokens to an Anthropic vault, and after the probe prints `credential: validation status <status>`. The status is `valid`, `invalid` or `unknown`. This credential is separate from the OAuth session Claude Code holds for its Sentry plugin.